**Q: So the transformation notes are really Claude's own account of its work, and an independent check needs a separate command?**

Correct. The code-modernization plugin treats `TRANSFORMATION_NOTES.md`, the notes that `modernize-transform` writes after rewriting a module, as Claude's own evidence. The independent re-check is another command:

```
/code-modernization:modernize-verify $system $module
```

Here `$system` is the legacy system and `$module` is the module that was rewritten. The verify command re-runs the tests, re-runs the comparison of legacy and new outputs, tries new inputs, and gives one verdict.